AI training in a retail company can feel like a mandatory exercise. One remedy Anthropic suggests is to have teams compete at solving real business problems with AI, on the view that learning then happens organically and the program gains energy. These competitions are hackathons, and Anthropic's Enterprise AI Transformation Guide for Retail cites them when it urges retailers not to overlook experiential learning.